**The `md5` and `size_bytes` from the Compliance API don't match the original file on the user's laptop. Also, can I trust `mime_type` to pick a parser?**

A mismatch is possible by design. In the Claude Enterprise Compliance API, `size_bytes` and `md5` describe the content claude.ai stored, which might be a processed image or text extracted from a document. They don't describe the file as uploaded.

As for the parser, don't rely on the declared type. The file name and `mime_type` can still name the uploaded format, and for a document stored as extracted text the download's `Content-Type` header can as well. Inspect the returned bytes to determine what format you have.